**Isn't the plugin user count just people who actually ran it?**

*I assumed `distinct_user_count` meant active users, and that a date range adds up the daily figures.*

Neither assumption holds. In the Claude API's beta Get Plugin Usage response (`GET /v1/organizations/analytics/plugins`), `distinct_user_count` covers distinct users with any recorded install or invocation activity for the plugin on the requested day. Someone who installed the plugin and never invoked it is included.

Date-range mode, which you turn on with `starting_date` and an optional `ending_date`, does not add daily values together. The count is recomputed as an exact distinct count across the whole window, so a member active on several days in the range counts once. Adding daily figures yourself could double-count such members.